# Which enums disappear and which survive in the Claude API SDKs for API version 2026-10-21

An enum with a single member offers no choice. Earlier Claude API SDKs still gave each required field that can hold only one value an enum type of its own. The Go, Java, PHP and Ruby SDK releases that use API version `2026-10-21` turn those fields into constants and remove the enum types, while the JSON sent and read stays the same. Nearly all affected fields are the type field of beta classes, most of them for Managed Agents. Optional fields are untouched and keep their enums.

| SDK | Example of a removed enum | The field becomes | Optional field that keeps its enum |
| --- | --- | --- | --- |
| Go v2 | `BetaManagedAgentsTextBlockType` | a type from `shared/constant` | `BetaManagedAgentsBashToolConfigParams.Type` |
| Java v3 | `BetaManagedAgentsTextBlock.Type`, member `TEXT` | a `JsonValue` filled in by the builder | `type` of `BetaManagedAgentsBashToolConfigParams` |
| PHP | `Anthropic\Beta\Sessions\Events\ManagedAgentsTextBlock\Type::TEXT` | a string defaulting to the one value | `type` of `Anthropic\Beta\Environments\BetaPackages` |
| Ruby v2 | `Anthropic::Beta::Sessions::BetaManagedAgentsTextBlock::Type::TEXT` | a constant | `type` of `Anthropic::Beta::BetaManagedAgentsGlobToolConfigParams` |

In each of these SDKs, `TextBlockParam` already treated its type this way, so the beta classes now follow an existing pattern.

Java's affected classes sit almost entirely under `com.anthropic.models.beta`, in `agents`, `deploymentruns`, `deployments`, `dreams`, `environments`, `memorystores`, `sessions`, `userprofiles` and `vaults`. PHP's are under `Anthropic\Beta`, and Ruby's are under `Anthropic::Beta`.

The replacement differs by language. Go code that declared its own variable, field or parameter with a removed type switches to the field's new type, for example `constant.AgentMessage`, and obtains the value from `constant.ValueOf[constant.AgentMessage]()`. PHP compares with a string, as in `$event->type === 'agent.message'`, where it previously used `Type::AGENT_MESSAGE->value`. Ruby puts the symbol where the constant stood: `event.type == :"agent.message"`.